**You have a session ID in `$SID`: fetch, lock or remove it**

An operator holding the ID of one Claude Managed Agents session usually works from a terminal, not from application code. Looking at the session, locking it irreversibly as read-only and erasing it permanently correspond to the three `ant` CLI lines below, in that order.

```sh
ant beta:sessions retrieve --session-id "$SID"   # look
ant beta:sessions archive --session-id "$SID"    # lock, no undo
ant beta:sessions delete --session-id "$SID"     # erase, permanent
```

Each one receives its target through `--session-id`.